Claude Opus 4.7 marks the dividing line for converting tokens into words, because the current Claude tokenizer arrived with that model. On this tokenizer, 1M tokens corresponds to roughly 555k words, or 2.5M Unicode characters. Models that came before it fit about 750k words into 1M tokens. The 555k estimate is the one to apply to the 1M-token context window of Claude Mythos 5.1.